Getting one's exact words when dictating with Claude Desktop requires turning off the Clean up dictation setting. Left in its default state, the dictation tidies what is spoken, which lets people fix their own wording mid-speech as they go. Both modes belong to quick write, the voice feature announced in beta on December 17, 2026.